If a Unity app built on the Zoom Video SDK starts behaving inconsistently after an update, the cause to look for is a mismatch between the version of the wrapper and the version of the native SDK. The partner-built Zoom plugin for Claude gives this diagnosis in the Video SDK Unity 5-Minute Preflight Runbook, as the third entry of its fast decision tree.